Before estimating a sprint, a developer at a podcast network lists what his planned Slack admin tool should do with Claude: report on settings, rewrite them, and clean up old entries. A colleague mentions that their Claude Enterprise organization has zero data retention.

That detail changes the plan. The tool would call the Claude Tag API, a beta for Claude Enterprise organizations that changes and audits the settings of Claude Tag, which is Claude working as a teammate in Slack. Zero data retention is one example of a restricted compliance configuration, and an organization with such a configuration can send only two request methods to this API: `GET` and `DELETE`. Every other method is off the table for that organization.

He should look up the method of each Claude Tag endpoint that the tool needs, then keep only the features that `GET` and `DELETE` requests can deliver.